At a travel-booking startup, a team lead sits in both the administrators' group and an engineering group. The developer who is wiring company logins into the itinerary agents' server wonders which access she will get, and which parts of her token the configuration has to match.

Three fields of the `auth.issuers` entry in a self-hosted Claude Managed Agents settings file answer this:

```yaml
issuer_url: https://login.example.com/oauth2/default
audiences: [api://cma-server]
roles:
  - group: cma-admins
    role: admin
  - group: "eng-*"
    role: developer
```

`issuer_url` has to equal the `iss` claim of the tokens from your OpenID Connect provider. `audiences` lists the values allowed in a token's `aud` claim, such as the identifier under which the server was registered. `roles` maps a group to `admin`, `developer`, or `user`. When several entries match, the highest role wins, so a lead in `cma-admins` and an `eng-` group gets `admin`.